A plant manager knows that a conveyor breakdown was logged on the shop floor and also written up by a technician. She fears it will be counted twice. A second write-up never says whether safety was involved.

The morning-plant-pulse skill in Anthropic's Claude for Manufacturing plugin sorts breakdown-diagnosis records under the `diagnoses` key of `pulse_model.json`. Records matched to an MES (manufacturing execution system) downtime row on asset plus start time appear in `matched_to_mes_row`, and the stoppage is counted once.

The second write-up belongs in `blocked_safety_unknown`. Those records form the first list and stay outside every figure and ranking. Records in `safety_flagged` lead the page. A record whose flag is true or false is already in the downtime rankings, either as its own row or on the MES row it matched.